**Q: We're staying on Claude Fable 5 for now. I keep hearing that forced tool calls return 400s. Do I have to rip them out this sprint?**

Not for Claude Fable 5. That model accepts both ways of forcing tool use in the Claude API, and so does Claude Opus 5:

```json
"tool_choice": {"type": "any"}
```

```json
"tool_choice": {"type": "tool", "name": "send_email"}
```

The first requires at least one tool call, and the second requires the named tool. The 400s you've heard about are a model-specific restriction, not an API-wide change. They come from Claude Fable 5.1 and 5.2, Claude Mythos 5.1 and 5.2, Claude Opus 5.5 and 5.6, and Claude Sonnet 5.5 and 5.6. You will need to change these requests when you move to one of those models.